Tomás builds an internal application that embeds Claude Code and hands it settings of its own. On company machines, the application's pre-approved tools and extra folders are ignored, while its blocks still work.

The explanation lies with `allowManagedPermissionRulesOnly`, a managed setting that limits which permission rules apply. When parent settings from an embedding host (the application that runs Claude Code) apply, Claude Code treats them as part of the managed tier, but filters them. It drops the host's `allow` rules and its `additionalDirectories`. It keeps the host's `deny` and `ask` rules, with one exception: `Read` and `Edit` rules whose pattern starts with `!` aren't kept.

Tomás also can't use a `!` rule to carve paths out of the managed rules. That holds for a host whether or not the key is set.